Support for the advisor tool, marked as beta at the time, reached the AWS module of the Anthropic Java SDK on 2026-04-09. It was recorded as an API feature and preceded the 2026-05-11 release that brought the client for Claude Platform on AWS. The release responsible for the beta advisor tool was anthropic-java-aws 0.2.0.